**Our whole app talks to Claude Opus 5.5 through Converse on bedrock-runtime. I figured continuing a cut-off answer with a resumption token would work there like anywhere else. Right?**

No, Converse is excluded. On Amazon Bedrock (bedrock-runtime), Resumable Messages work through InvokeModel only. Resumable Messages is the beta feature in which the API pauses a long turn and returns a resumption token, so that Claude continues from where it stopped in a later request.

Your model is fine: Claude Opus 5.5 is on the bedrock-runtime list for this feature. The obstacle is the operation you call. To use Resumable Messages on bedrock-runtime, send those requests with InvokeModel in place of Converse. The feature is also unavailable in AWS GovCloud.